A data analyst packaged a reporting skill in a Claude Code plugin. The skill expects the shell to know where the plugin lives, but when Claude runs the helper script, the location comes up empty.

The plugin path variables `CLAUDE_PLUGIN_ROOT`, `CLAUDE_PLUGIN_DATA`, and `CLAUDE_PROJECT_DIR` are absent from the environment of commands that Claude runs through the Bash tool. That holds in the main session and in a subagent alike.

She should put the `${...}` reference into the Markdown body of the skill. Claude Code substitutes the path inline when it loads the content, so the instruction already holds the real location:

```markdown
Run "${CLAUDE_PLUGIN_ROOT}/scripts/report.sh" to build the weekly report.
```

Here `${CLAUDE_PLUGIN_ROOT}` becomes the absolute path of the plugin's installed version. The reference can sit anywhere in the body, and command and agent content work the same way.